**Q: The issue-to-PR example in the Managed Agents cookbook uses a fake GitHub CLI rather than the real one, right?**

Right. The notebook `CMA_orchestrate_issue_to_pr.py`, in Anthropic's claude-cookbooks repository, drives an issue all the way to a merged pull request through a mock `gh` CLI, and takes about 5 minutes. Its `orchestrate/` fixture under `managed_agents/example_data/` contains a mock `gh` script that persists state in `.gh-state/`, an `issue_42.json` describing a vague Unicode bug, and a small `src/` + `tests/` repo with the bug planted. The chain has two obstacles built in: the agent has to recover from a CI failure mid-flight, and it has to address a docstring nit from the review bot before it can merge.